**Q: Some researchers in our HIPAA organization want to add a server to Claude Science over SSH, but they don't have Claude Code yet. Anything I should warn them about before granting it?**

Yes, warn them about their Cowork tasks. In a HIPAA organization, members need access to Claude Code to add an SSH machine. Before you give it to members who don't have it, ask them to copy any work they need out of their Cowork task folders. Once they have access, their computers can, by default, permanently delete Cowork tasks that have been inactive for more than 30 days.

Remind them too that Claude Science isn't covered under your Business Associate Agreement, so protected health information must be kept out of it.